**Two setups, one place to put the prompts**

Consider a developer who uses Claude Code at the terminal and also maintains a research agent that sends requests straight to the Claude API. Where should Anthropic's model-specific prompt text go? It belongs in the research agent, and only if the matching behavior appears there. Direct API callers are the intended users of the Claude Opus 5.6 prompting patterns. Nothing has to be copied into Claude Code, since that tool assembles requests and prompts on its own.